**Weird one: I have a Cowork telemetry settings event where the old endpoint and the new endpoint are identical. Is the log broken, or did somebody just save without changing anything?**

The endpoint may really have changed. In the Claude Compliance API activity `org_cowork_otlp_settings_updated`, which covers an organization's Cowork OpenTelemetry export settings, `previous_otlp_endpoint` and `new_otlp_endpoint` keep only the scheme, host and port, as in `https://collector.example.com:4318`. The path, query string, user name and password are not recorded.

An edit confined to one of those omitted parts, such as a new path on the same host and port, therefore yields matching previous and new values. Equal strings tell you that the recorded portion stayed the same; they don't prove the full endpoint did.